**Q: I maintain a Claude Code plugin marketplace and want to rename a plugin. Will everyone who installed it have to edit their settings?**

Not if the rename is in your marketplace's `renames` map and their version of Claude Code is recent enough. Claude Code 2.1.193 (June 25, 2026) improved plugin auto-rename: it began following marketplace `renames` maps automatically and updating the user's settings to the plugin's new name.

Two things follow for your users. Their settings get rewritten by Claude Code, so they may notice the new plugin name appear where the old one was. The automatic behavior also dates from 2.1.193, so ask anyone who reports trouble to run `claude --version` and confirm they have that release or a later one.